The organization Admin role is the only role in the Claude Console that can view or manage grants, which Anthropic issues to an organization approved for a program such as the Cyber Verification Program. People holding any other role can neither see grants nor manage them. Giving a workspace access to a program therefore begins with signing in to the Console as an organization Admin.